**`/sandbox` and Ubuntu's AppArmor restriction**

The `/sandbox` command and the sandbox startup warning were improved on Linux in Claude Code 2.1.310 (October 23, 2026). When Ubuntu's AppArmor restriction on user namespaces keeps bubblewrap from starting the sandbox, both began naming that restriction as the cause. They also started explaining how to lift it. The improvement was specific to Linux.